An analyst who types "model won't balance", "something's off in my model", "debug model", "model check" or "model review" is asking for a spreadsheet audit, and so is one who writes "audit this sheet", "check my formulas", "find formula errors", "QA this spreadsheet" or "sanity check this". These are the listed triggers for a skill that looks for formula inaccuracies, errors and common mistakes. That skill is `audit-xls`, shipped in the earnings-reviewer agent plugin of Anthropic's anthropics/financial-services repository on GitHub.